Keeping up with team communications, managing teams and organizing a workspace in RingCentral Team Chat can be done from inside Claude, with no need to switch to another tab. The link between the two comes from a Claude marketplace plugin named RingCentral Chat, whose listing sums up its aim as "Stay on top of team communications and collaborate in RingCentral Team Chat directly within Claude." The connector carries a Beta label.